**Smallest working Claude call in TypeScript? Just send a message and print the answer.**

With the Anthropic TypeScript SDK, call `client.messages.create()` and pass `max_tokens`, `messages` and `model`:

```typescript
const client = new Anthropic();

const message = await client.messages.create({
  max_tokens: 1024,
  messages: [{ role: "user", content: "Hello, Claude" }],
  model: "claude-opus-5-6"
});

for (const block of message.content) {
  if (block.type === "text") {
    console.log(block.text);
  }
}
```

The client reads your key from the `ANTHROPIC_API_KEY` environment variable by default. This example sends one user message to the model `claude-opus-5-6`. The reply arrives as a series of content blocks in `message.content`, and each block has a `type`. To print the answer, loop over the blocks and read `block.text` only from those where `block.type === "text"`.